Two Claude-based agents in anthropics/commerce-agents, one serving customers and one serving back-office staff, rest on the same underlying mechanisms. Anthropic's repository splits the code accordingly. What belongs to a role, meaning its types, prompts, tool contracts and gates, lives in `shopping_agent` or `merchant_agent`. What the two roles share sits one layer below, with a separate module for each mechanism, and the runtimes import from both layers. That lower, shared layer is the `commerce-common` package, whose import name is `commerce_common`.